Ngozi is a junior engineer at a property management firm, asked to build her first service that receives Zoom events over an always-open connection. She learns best from a sample project, and her team writes JavaScript on the server.

The `setup-zoom-websockets` skill, in the partner-built Zoom plugin for Claude, lists one sample repository under its "Official / Community" heading: `just-zoomit/zoom-websockets` on GitHub, at https://github.com/just-zoomit/zoom-websockets. The skill labels it as Node.js and describes it as a "WebSocket sample with S2S OAuth."

S2S OAuth means Server-to-Server OAuth, the app type that the skill names as a prerequisite for Zoom WebSockets. Such an app is created in the Zoom Marketplace and provides an Account ID, Client ID and Client Secret. The skill also requires a WebSocket subscription with events enabled, so Ngozi needs both in place for her own service.